**Questions and answers: data handling for the Claude Messages API**

*Is the Messages API eligible for zero data retention?*

Yes. The Messages API, which gives direct prompting access to Claude models, is eligible for zero data retention, abbreviated ZDR. The calls in question are standard API calls for generating Claude responses.

*Does that eligibility come without conditions?*

No. Restrictions apply to the group of models that Anthropic calls Covered Models. The full status reads "Eligible (restrictions apply to Covered Models)", and a summary that keeps only the first word is incomplete.

*What is the HIPAA status?*

The Messages API is eligible for HIPAA readiness. Its status on this item is simply "Eligible".

*Is the Covered Models note attached to both statuses?*

It is attached to the zero data retention status. The HIPAA status for the Messages API is given with no such parenthetical and no further details.

*Which endpoint do these statuses describe?*

One endpoint is named as applicable: `/v1/messages`. Both the ZDR eligibility and the HIPAA eligibility of the Messages API refer to it.

*Can these answers be carried over to another Claude Platform feature?*

They describe the Messages API at `/v1/messages`. The Files API, for example, is where an image is uploaded before a message references it through the `file` source type. Its data handling is a separate thing to check, because the statuses above are stated for `/v1/messages` alone.